**Can one person flood our queue with requests for more Claude usage?**

*Wondering whether my review tool has to deduplicate per member.*

They can't stack open ones. A Claude Enterprise member has at most one spend limit increase request in `pending` status at a time, and that pending request blocks a new one. It is also the only thing that blocks one. A member whose request was `denied` can ask again immediately, so repeat requests can arrive one after another.

A denial doesn't tie your hands either. An admin can still raise that member's spend limit directly at any time, which in the Spend Limits API means setting a per-user override with `POST /v1/organizations/spend_limits`.